Fiona Fung, who directs engineering for Claude Code and Claude Cowork, argued at Code w/ Claude SF 2026 that engineering bandwidth was for years the expensive part of building applications. Software planning and shipping processes, first waterfall and then agile, were built around that cost. On the Claude Code team, she said, writing code, writing tests and refactoring rarely slowed work down anymore. The bottlenecks did not go away, however: verification, code review and security took their place.